An agency developer wants a recurring cleanup job to run in the cloud on a schedule. He has seen a friend set up something like that in Claude Code with a personal login, but he can't find the option on his work laptop.

The feature he has in mind is cloud scheduled tasks, and nothing is misconfigured on his machine. His Claude Code command-line tool is connected to Claude for Government, where it is in early access and signs in through the **Cloud gateway** screen with his agency account. In that setup, the tool has no access to Claude Code features that require a claude.ai account. Cloud scheduled tasks are one example, and cloud sessions and Remote Control are two more.

He can confirm which setup he is on by running `/status` inside Claude Code after sign-in: **API provider** reads **Cloud gateway**, and **Gateway URL** shows the agency's gateway address.